**I list, update and remove Claude Enterprise members with `client.organization.users` in Python, so I expected to find sign-out there too. Where is it, and must I set a header myself?**

Signing a member out everywhere is a beta feature of the Admin API for Claude Enterprise organizations, so the Python SDK puts it under `client.beta`. The `list`, `retrieve`, `update` and `remove` methods stay under `client.organization.users`.

```python
import anthropic

client = anthropic.Anthropic()

user = client.beta.organization.users.sign_out("user_01AbCdEfGhIjKlMnOpQrSt")

print(f"id: {user.id}")
```

Every request to this endpoint needs the header `anthropic-beta: admin-user-sign-out-2026-10-08`, and the SDK adds it for you. Set `ANTHROPIC_API_KEY` to an Enterprise Admin API key that has the `write:members` scope before running the code.